Skipping the follow-up send-events call when launching Claude Managed Agents work became possible on July 22, 2026. A client could place as many as 50 `user.message` and `user.define_outcome` events directly in the `POST /v1/sessions` request, and the agent loop would start in that same call as long as at least one event was present. The parameter that carries them is `initial_events`.